`RUNBOOK.md` and `troubleshooting/common-issues.md` are the two troubleshooting files offered by the `setup-zoom-webhooks` skill of the Zoom plugin in anthropics/knowledge-work-plugins. `RUNBOOK.md` contains 5-minute preflight checks that are meant to be run before deep debugging of a Zoom webhook problem. `troubleshooting/common-issues.md` deals with three topics: signature verification, retries and URL validation.